**Q: I keep seeing "Delegation" in Anthropic's course for creatives. I assumed it just meant giving a task to the AI. Is there more to it?**

There is. Delegation is one of the four competencies in the AI Fluency Framework, and the Claude Academy course "AI Fluency for creative work" treats it as having three parts: Problem Awareness, Platform Awareness, and Task Delegation. So Task Delegation sits alongside two kinds of awareness and is only a third of the list. One of the course's learning goals is that you can apply Delegation, with all three parts, to a real project.